**Only 20 entries come back for a Bundle that has more**

Diego maintains a Claude Tag Bundle with around 60 host entries. His script asks the Claude API for the list and prints exactly 20 rows, and he suspects that some entries were deleted.

The count comes from the page size. List Bundle Domains, the beta endpoint that returns the hosts a Bundle allows or blocks, has an optional query parameter called `limit`. It sets the number of items per page, accepts values between 1 and 100, and defaults to 20 when it is left out.

Diego raises it to the maximum:

```
GET /v1/organizations/claude_tag/bundles/{bundle_id}/domains?limit=100
```

All 60 entries now fit on one page. A value above 100 is outside the allowed range, so a Bundle with more than 100 entries still needs several requests, each passing the previous response's `next_page` as `page`.